**Creating, searching, and updating tasks, projects, and notes from Claude**

Someone who wants Claude to create tasks, look up projects, or update notes in a work management platform can find an integration for this in the Claude marketplace on claude.com. Three actions are named in its summary (create, search, and update), and they apply to three kinds of content: tasks, projects, and notes. The integration is MeisterTask, and its marketplace page offers an "Add to Claude" button.